An IT technician is replacing forty laptops at a field office, and staff keep asking how their Claude Desktop data will reach the new machines.

Claude for Government handles this with **Export and import between computers**. The setting lets members export their Claude Desktop data to a zip file and import it on another computer. It is off by default and applies to Claude Desktop 6.6395.0 or later; earlier versions ignore it.

A tenant administrator or organization owner turns it on in the admin portal:

1. Go to **Settings > Config > Product availability**.
2. Expand **Export and import between computers**.
3. Turn on its switch.
4. Click **Save changes**.

Each member then exports on the old laptop and imports on the new one. The zip file isn't encrypted, which the technician should tell staff before they start moving files.